**Briefing: the long-horizon coding agent demo from re:Invent 2025**

The GitHub repository anthropics/riv2025-long-horizon-coding-agent-demo holds an autonomous coding agent that builds full-stack web applications from GitHub issues. It is built on AWS Bedrock AgentCore and the Claude Agent SDK.

**Status.** The repository was made for the AWS re:Invent 2025 demo and is now archived. It is no longer maintained, and its code is provided as-is for reference. The README says no further updates, bug fixes or security patches will be made, and issues and pull requests will not be reviewed.

**How a build happens.** Someone opens a GitHub issue, and a team admin approves it by adding a rocket (🚀) reaction. From there the agent, which runs in an AWS container, clones the repo, writes all of the code, commits it and deploys a live preview. ONBOARDING.md puts it this way: "No human writes a single line of the generated app."

**What it demonstrates.** According to ONBOARDING.md, the project shows long-horizon agentic software engineering. That term means an AI agent independently working through a multi-hour, multi-phase development workflow without human intervention. The phases run in this order: infrastructure, backend, frontend, tests, deployment. The agent uses real development tools along the way, among them Git, CDK, Playwright and DynamoDB.

**Who uses it.** There are two audiences. The operator configures `PROJECT_NAME`, pushes the Docker image and creates the GitHub issues that trigger builds. Demo attendees form the second group, and they watch the agent build a real app live; the demo was shown at re:Invent 2025.